**Q: I made my own profile in the claude-quickstarts `openshell-policy/` demo. Every proposal gets rejected, and one host came back `revoked`. What controls these?**

Two different things. A proposal is a rule the agent asks to have added to its policy. The code `proposals_disabled` means `profiles.<name>.proposals` is off in `agentpolicy.yaml`. Off is the default for a profile not listed, and only the demo's `hello` profile has it on. The code `revoked` points to the profile's `revoked.txt`, which lists a host and port that a person or `shrink` took away. Proposals for it are escalated, and `promote` skips the grant, saying it `is in revoked.txt`. Deleting that line gives the access back, and that decision belongs to the user.